Lukas runs infrastructure for a European engineering office and is adapting a US colleague's Claude apps gateway configuration for Amazon Bedrock. His plan is to swap `us-east-1` for a European region and change nothing else.

More is needed. On a `bedrock` upstream in `gateway.yaml`, the entry that sends inference through Amazon Bedrock, `region:` is the API endpoint region. Cross-region inference profiles route across the geo (US, EU, APAC).

For a non-US region like his, Lukas has to add a `models:` block, the gateway's admin-curated model list, with the right per-upstream IDs. The same requirement applies to AWS GovCloud (US) regions and to provisioned-throughput ARNs. He sets `region:` to his endpoint region, adds the block, and restarts the gateway, which reads its configuration file once at startup.